**Status of the Claude Enterprise Analytics API report endpoints**

The Claude Enterprise Analytics API has four report endpoints under `/v1/organizations/analytics/`: `usage_report`, `cost_report`, `user_usage_report` and `user_cost_report`. All four are classed as legacy, and all four are still supported. The newer way to get the same kind of data is the Usage and Cost Analytics API, which is in beta and has two endpoints: `/analytics/usage` for token and request counts, and `/analytics/cost` for cost in USD.